**Q: Am I right that /cost-per-lead in Windsor.ai for CRM & Pipeline ties campaigns to CRM contacts using the UTM campaign?**

Yes. The `/cost-per-lead` command in this Claude plugin matches each ad campaign to CRM contacts by UTM campaign, the campaign tag carried in a tracked link. It reports more than its name suggests. For each ad campaign it gives three figures: cost per lead, cost per opportunity and cost per won deal. The plugin connects the ad accounts and the CRM to Claude through Windsor.ai.